**Comparison: Claude in Figma Sites and in Figma Make**

Figma, the collaborative design and development platform, built Claude into two products. Both turn ideas into code-backed software, according to Anthropic's case study of Figma, but they start from different material and produce different results.

| | Figma Sites capability | Figma Make |
|---|---|---|
| Starting point | An existing website design | A description, or an existing Figma design |
| User action | Select elements and type a natural language prompt | Type a prompt, or copy mockups from Figma Design |
| What Claude produces | Code that adds interactivity while preserving the details of the original design | A fully functional prototype or app with complex logic, animations and responsive behaviors |

A sample Figma Sites prompt is "add a hover effect that tilts when my mouse is over it." The website design already exists, and the request concerns how a selected element behaves.

Figma Make can also begin with nothing drawn. Holly Li, product manager for Figma Make, described it as "a way to go from idea to real software," where a user starts either from scratch or from a design created in Figma. She said she prototyped a new product flow with Figma Make in five minutes, which she said would earlier have been "literally impossible" for her alone as a product manager without design and engineering support.

Li also stated Figma's design philosophy about finished work: "AI should meet designers where they are." In her account, someone who has already crafted a design shouldn't have to start over, and Claude adds the interactivity while respecting every pixel the designer placed.